**Q: I spotted `subscription_cancellation_scheduled` in our Claude activity log. Does that mean the subscription ended right then, with no way back?**

It doesn't. In the Claude Compliance API feed (`GET /v1/compliance/activities`), `subscription_cancellation_scheduled` records that a cancellation was scheduled for the end of the billing period. A scheduled cancellation can be reversed, and the feed records that reversal as `subscription_resumed`.

To see whether the cancellation you found was later undone, request both types and compare their `created_at` values:

```
GET /v1/compliance/activities?activity_types[]=subscription_cancellation_scheduled&activity_types[]=subscription_resumed
```

Both activities carry an `actor` plus the optional `id`, `created_at`, `organization_id` and `organization_uuid` fields, and neither has fields specific to its type beyond those.